At a game studio, a build engineer looks after an internal Claude Code plugin whose location comes from a command that prints a directory. She opens the plugin's entry under `~/.claude/plugins/cache/` expecting ordinary files, finds links instead, and suspects a broken install.

The install is fine. Her plugin has a `command` source and uses link mode. For that combination, Claude Code loads the directory that the command printed in place, and it reaches that directory through links in the plugin's cache entry. The real files are in the printed directory, so that is where she should look when she wants to see what Claude Code is loading.

This differs from most marketplace plugins, which Claude Code copies into `cache/<marketplace>/<plugin>/<version>/` at install and loads from that copy.